During long sessions of Fatima's travel-planning agent, Claude consults a second model for advice many times in one conversation. She set `cache_control` on the tool and assumed the second model's prompt would be reused between consultations.

The advisor tool (`advisor_20260301`) in the beta Messages API has a separate optional field for that purpose, named `caching`. Both fields take a `BetaCacheControlEphemeral` value, but `caching` is the one that covers the advisor's own prompt. When it is set, each advisor call writes a cache entry at the given TTL (time to live), so subsequent calls in the same conversation read the stable prefix, the unchanged opening part of the prompt. When `caching` is omitted, the advisor prompt is not cached.

Fatima's fix is to add `caching` to the advisor definition, alongside `type`, `name` and the required `model`.